Merging two regional offices left an elevator maintenance company with a wish list of 70 label categories for its Claude projects, plus a migration script that clears old labels and sets new ones in a single call.

Both plans meet the same number. For project tags in the Admin API (beta, header `ce-project-tags-2026-10-09`), an organization can have 64 active tag keys, a tag key being one label category. The list of 70 has to shrink by at least six.

Separately, one request to `POST /projects/{claude_project_id}/tags` under `https://api.anthropic.com/v1/organizations/apps` can include 64 tag keys, and removals count toward that total. The script adds up the keys it sets and the keys it removes before sending. A different limit also applies to the result: a project can hold at most 16 tags after the request.